**Q: New to all this. I want to try prompts in the Console playground and later write an agent. Will the credits from my Max plan pay for both, or will I be asked for card details first?**

Both are paid for, and you don't need to add a payment method to Claude Platform to use the credits. The monthly API credits included with Claude Max, Ultra, and Team plans cover four things:

- the Claude API
- Claude Managed Agents
- the Claude Agent SDK
- the playground in the Claude Console

You can experiment in the playground first and then build your agent on the API, Managed Agents, or the Agent SDK, all in the Console organization that you linked to your plan. The credits don't cover Claude Code, extra usage in the Claude apps, or any cloud platform.